A developer running a homework-help app on the Claude API hears from students that answers take forever to show up. The answers are a sensible length, and she doesn't want to change what the model can do. Her students are mostly reacting to a blank screen.

Streaming and thinking display fit this complaint. Streaming sends the response while it is being written. Thinking display is the `display` field on the thinking configuration, which decides what streams while the model reasons before answering. Both levers change how long a wait feels more than how long it is.

She should stream the student-facing requests and choose a `display` setting that gives students something readable during the thinking phase. She should expect students to see something earlier, without counting on a much shorter time to finish. If the total time must drop, that calls for other levers, such as fewer output tokens.